Hannah is planning a booking site for a pottery studio on Netlify. Her checklist includes backend logic, file uploads, a relational database, resized photos, a contact form and fast page loads. She wants to check whether one add-on for Claude Code can guide her through all of it.

The Netlify Skills plugin for Claude Code has skill references for these areas:

- serverless functions
- edge functions
- Blobs object storage
- managed Postgres (Netlify DB)
- Image CDN
- forms
- caching
- configuration
- CLI and deployment
- framework adapters
- AI Gateway

Hannah can match her list against it: functions for backend logic, Blobs for stored files, Netlify DB for the database, Image CDN for photos, forms for inquiries and caching for speed. With Netlify Skills installed, she asks Claude about each feature as she reaches it.